**Q: If I deny Bash completely in Claude Code, can Claude still open a WebSocket watch? Does it matter when I add the rule?**

It can't, and the timing decides what you see. With a `Bash` or `Bash(*)` deny rule in place when the session starts, Claude doesn't have the Monitor tool at all, so it can't start the watch.

If you add the rule during a session on Claude Code v2.1.319 or later, Claude's next `Monitor` call is refused with this message:

```
Permission to use Monitor has been denied: it runs code as Bash does, and a rule denies Bash.
```

Narrowing the rule to specific commands, such as `Bash(rm *)`, lets the watches run.